**Letting one agent coordinate others, and stopping another from doing so**

A team behind a recipe app has two agents on Claude Managed Agents (beta). The first audits the whole recipe catalog and should be able to write a program that runs many other agents. The second answers short cooking questions and should never do that. The team wants to know where the switch is.

The capability is called dynamic workflows: it lets an agent write workflows, which are programs that run many agents and combine their results, and start runs of them. It is turned on or off with the `workflows` setting, which sits in the agent's `multiagent` block. The team turns it on in the catalog agent's block and off in the question agent's block. In the C# and Go SDKs, the names are capitalized: `Workflows` inside `Multiagent`.